Code hosted somewhere other than GitHub needs no special resource type in self-hosted Claude Managed Agents. Once the host is allowed, check who can commit to the repository, because those people can direct the agent by way of its `.claude/skills` directory. Then create the session with the HTTPS URL and an access token in a `github_repository` resource, the type used for all hosts. Rotating that token later uses the Accessing GitHub requests, which a self-hosted server supports.